The `error.details.error_code` field of an Admin API response is where a failed sensitive action (a request that can change access, weaken protections or move data in a Claude Console organization) reports its code. Two values pair with two statuses:

| Status | Code | Meaning |
| --- | --- | --- |
| 403 | `api_key_sensitive_actions_disabled` | An API key was sent; send an access token |
| 400 | `cannot_remove_last_rbac_role` | The organization would be left without an admin |

A 400 on a request about an admin can also arrive with no code at all.